Global CSS resets, style rules applied to every element on a page, are named in the Zoom plugin's Meeting SDK troubleshooting guide as a possible cause of a missing toolbar or missing controls in the Zoom Meeting SDK for web. The guide says not to use this rule:

```css
* { margin: 0; }
```

Its recommendation is to scope styles to your own app instead.